**Trace context and the Claude API**

A span records one operation, and a trace groups related spans into a tree. Once an organization has an OpenTelemetry destination, which names an observability platform's OTLP endpoint, the Claude API sends it a span for each model request and tool use that it runs. Left alone, these spans form traces of their own, with no link to the application that made the request.

The link is the W3C `traceparent` header, from which the API reads each request's trace context. The header also carries a sampled flag. A request whose flag is off gets no span from the API, and the spans that would sit under it are not emitted either.

With the Anthropic SDK, the application sets up SDK tracing and makes its call inside one of its own spans. In this Python example, `client` is an Anthropic client and `session` is an existing Managed Agents session, reached through the SDK's `beta` namespace:

```python
from opentelemetry import trace

tracer = trace.get_tracer("my-service")

with tracer.start_as_current_span("summarize_issues"):
    client.beta.sessions.events.send(
        session.id,
        events=[
            {
                "type": "user.message",
                "content": [{"type": "text", "text": "Summarize the open issues"}],
            },
        ],
    )
```

The result has three levels: `summarize_issues` contains the SDK span, and the SDK span contains the API span. All of them need to reach the same observability platform for it to display one trace.

Other clients copy the current span's context into the headers themselves. In Python, one call adds it to a `headers` dictionary:

```python
from opentelemetry.trace.propagation.tracecontext import TraceContextTextMapPropagator

TraceContextTextMapPropagator().inject(headers)
```

Those headers might then accompany a POST to `https://api.anthropic.com/v1/sessions/{SESSION_ID}/events`, along with `anthropic-version: 2026-10-21` and `anthropic-beta: managed-agents-2026-04-01`.